**My manager wants my Claude Docs write-up as a Word file, and possibly as slides next week. What can I get it out as?**

Click "Export" in the doc and choose Word (.docx). The other choices are PDF (.pdf), Markdown (.md), and Google Docs, plus HTML and plain text, both of which sit under "More formats." Slides take a different path. Instead of picking an export format, ask Claude to turn the doc into a presentation with Claude Slides.